**Q: Added `stream=True` to `tool_runner` in Anthropic's Python SDK. The loop variable doesn't look like a message anymore. What is it, and where did my message go?**

With `stream=True`, the Python tool runner (beta) yields `BetaMessageStream` objects, one for each turn of the conversation with Claude. A `BetaMessageStream` is used in two ways. You iterate it to receive events as the turn's response comes in, and you call its `get_final_message()` method to obtain the accumulated message for that turn.

```python
for message_stream in runner:
    for event in message_stream:
        print("event:", event)
    print("message:", message_stream.get_final_message())
```

In this snippet `runner` comes from `client.beta.messages.tool_runner(...)` created with `stream=True`. Notice that `get_final_message()` is called on the stream, not on the runner, so there's no need to stitch the events together yourself.